**Fields of `SettingRetrieveResponse`**

The `SettingRetrieveResponse` object, returned by the Claude Compliance API's `GET /v1/compliance/organizations/{organization_id}/settings`, has four fields. `type` is optional and defaults to `"effective_organization_settings"`. `api_keys` is an array of objects. `organization_id` is a string. `settings` is an array whose items can take many types, Boolean, Integer and String among them.

```
type: optional "effective_organization_settings"
api_keys: array of object
organization_id: string
settings: array of Boolean or Integer or String or 11 more
```